Three attempts is the default limit in Anthropic's January 2026 example of building code with one agent and checking it with another. After a failed check, the reported issues are added to the requirements for the next try, and an exception follows the last failure. The building agent gets `tools=[read_file, write_file, list_directory]` and the checking agent gets `tools=[run_tests, execute_code, read_file]`. The checker's prompt ends with these lines:

```
Run: pytest --verbose
Only mark as PASSED if ALL tests pass with no failures.
```

"Building multi-agent systems: When and how to use them" names the agents `CodingAgent` and `VerificationAgent`, and the retry loop `implement_with_verification`:

```python
def implement_with_verification(requirements: str, max_attempts: int = 3):
    for attempt in range(max_attempts):
        result = CodingAgent().implement_feature(requirements)
        verification = VerificationAgent().verify_implementation(
            requirements,
            result['files_changed']
        )

        if verification['passed']:
            return result

        requirements += f"\n\nPrevious attempt failed: {verification['issues']}"

    raise Exception(f"Failed verification after {max_attempts} attempts")
```